"Kill the old key first, then wire up the new login," suggests a teammate on a wedding-planning app's seating-chart assistant. Couples use it every evening, and the developer does not want Claude API calls to stop midway through the switch.

The order is the reverse when migrating to Workload Identity Federation, where the workload exchanges a JWT from its identity provider for a short-lived Anthropic token. `ANTHROPIC_API_KEY` stays in place while federation is configured in parallel and the federation rule is confirmed to match the workload's token. The key keeps winning at this stage because it outranks federation in the SDK's credential precedence. Next, the variable is unset wherever it is injected, and `ant auth status` confirms that federation now wins. Deletion comes last: once the workload is running on the federated token, the developer deletes the key on the Claude Console's API keys page (`platform.claude.com/keys/api-keys`).